A new hire at a resort chain has three briefs on his desk: attract first-time guests, bring back lapsed ones, and sell extras to people checking in soon. He wonders how differently each must be written up. In the marketing-campaigns skill of the merchant agent in Anthropic's commerce-agents repository, these campaign shapes differ only in two fields passed to the drafting tool `stage_campaign`: the audience and the objective, which is the measurable the draft should move.

An acquisition push names people who have not bought before and first orders in the window. A win-back names people inactive for a set period and their activity a month later. A pre-arrival or last-call send names people with a date coming up and the add-on or sell-through it should move. His three briefs match those three shapes in order.